# Worked example: a Support group with role-based access in Claude Enterprise

Dana administers a Claude Enterprise organization through a custom role that has both Identity & Access and User Management set to "Can manage." She wants the support team's access to come only from its group.

**Creating the group.** In Organization settings > Groups, Dana clicks "Add group" and enters `support-emea` as the Group name. She sets the Display name to "Support team," which replaces the group name in places like the project sharing picker. She assigns an existing custom role, searches for the twelve agents instead of clicking "Add all members," and clicks "Add group."

**Changing member roles.** The User role includes built-in permissions, as do Admin and Owner. Dana opens each agent's role dropdown and selects "Custom." A Custom member has no default capabilities, so the group's custom role now decides everything. Owners and Primary Owners could make the same change. For a larger team, mapping an identity provider group through group mappings assigns "Custom" at scale. When SCIM directory sync and group mappings are both on, the mapping is the route to use, since a role set another way reverts at the next full sync.

**Plugins.** Groups control plugin access in chat, Cowork, and Claude Code. One plugin in the organization's marketplace gets a group-level override of "Required" for the support group. The other possible values are "Available to install," "Installed by default," and "Not available."

**Spend limits.** These are set in Organization settings > Usage by Owners, Primary Owners, or custom roles with Billing set to "Can manage." Dana's role lacks that permission, so she asks an Owner.